The examples/ and scripts/ directories serve different roles in a Claude Code plugin skill, according to the skill-development skill in Anthropic's plugin-dev plugin. The examples/ directory holds working code that users can copy and adapt directly: complete, runnable scripts, configuration files, template files and real-world usage examples. The scripts/ directory holds utility scripts, namely validation tools, testing helpers, parsing utilities and automation scripts, and these should be executable and documented.